The system prompt of a Claude Managed Agents session automatically receives a short description of every memory store mount. A memory store (public beta) is a persistent collection of text documents mounted as a directory in the session container. The injected note covers the name, the path, the `instructions` set on the resource entry, and the access level. As a result, the agent knows the store exists without the developer bringing it up.